`/output-style [name]` was added as a slash command in Claude Code 2.1.269 on September 11, 2026. The command covered two jobs: listing output styles and switching between them. Its reach went beyond an ordinary local session, since the release made it work over Remote Control and in cloud sessions and other headless sessions too.

```text
/output-style [name]
```